**Design note: a testable support assistant in Rust**

The assistant calls `claude-opus-5-6` through the Claude API Rust SDK (`anthropic`, in beta), accepts screenshots and PDF manuals, and uses tools.

*Attachments.* Raw bytes go straight to the SDK, which does the base64 encoding. A PNG screenshot becomes `ImageBlockParam::from_bytes(bytes, Base64ImageSourceMediaType::Png).into()`, placed beside `ContentBlockParam::text("...")` in the array given to `MessageParam::user`. Manuals use `DocumentBlockParam::from_pdf_bytes(bytes)`.

*Sizing.* Before sending, the service measures the request with `client.messages().count_tokens(MessageCountTokensParams::from(&params))`. The count request is derived from the message params that already exist, so nothing is assembled twice.

*Code we own.* The crate provides neither a tool runner nor MCP helpers. We write the tool-use loop manually. For the tools on our MCP server, the options are the MCP connector or declaring those tools as our own. Refusal fallback middleware is also absent. We rely on server-side `fallbacks`, and for any platform lacking them we retry on the fallback model in our own code.

*Testing.* Those hand-written paths need tests, and the SDK ships a mock for this purpose. It is enabled as a dev dependency:

```bash
cargo add --dev anthropic --features test-util
```

A test creates the mock, queues a reply, and takes a client from it:

```rust
let api = anthropic::transport::mock::MockHttpClient::new();
api.push_message(Message::mock("Hi"));
let client = api.client();
```

Application functions receive the client as an argument, so a test can pass in `api.client()` in place of the production client.